**Where the Google Cloud JSON key goes in Claude Tag**

An admin holding the JSON key file for Claude's Google Cloud service account hands it to Claude Tag through a connect form. The entire file is pasted into the field labeled **Claude's service account key (JSON)**, and **Connect** saves it. The form opens from **Organization settings > Claude Tag > Claude's connectors** after clicking **Add** and picking **BigQuery**. If this is the first BigQuery credential added from that tab, saving turns it on across all workspaces and channels. These steps set up the Claude Tag BigQuery connector.